**Briefing for SSH host administrators: Claude Desktop v6.28899.2**

Code sessions in Claude Desktop can run Claude Code on a remote host over SSH. In third-party (3P) deployments, the release dated 2026-11-19 brought one new key for these hosts and one update hazard tied to a plugin setting.

The new key, `sshHostSandboxUnavailable`, arrived in beta. Set to `refuse`, it stops new SSH sessions on every Windows host and on other hosts where Claude Code's sandbox can't start. Some cases fall outside it, and the key's help lists them.

The hazard applied to organizations that had `userPluginMarketplacesEnabled` turned off. A breaking change meant that, with the key off, plugins kept in skills folders usually no longer loaded. Their hooks and servers stopped, and `/plugin-authoring` became unavailable. Plain skills were unaffected and continued to load. A notice appeared only in a local session that had such a folder and no launcher, so an SSH session showed none.

With the key off, timing the update mattered. An SSH session left running through it reached a state where Claude's questions and prompts went unanswered. As soon as someone opened the session or sent it a message, Claude Code restarted, and the running tool call and any background shells were lost. A long build running in a background shell, for example, would not survive that restart. The guidance was to let work finish before updating.